**Worked example: preparing an old deck for a meeting with Claude's Google Slides plugin**

Suppose a team lead has a presentation from an earlier project, a page of new notes, a chart kept in Google Sheets, and a meeting coming up. The Google Slides plugin from the Claude marketplace connects Google Slides to Claude, so Claude can read the deck and change it. The lead shares a link to the presentation and works through these requests.

1. The lead asks Claude to summarize the deck, to see what it currently says.
2. Next, Claude turns the new notes into slides and adds them to the existing deck. The plugin's listing names this as one of the jobs it is useful for.
3. To refresh the outdated parts, another use the listing mentions, Claude writes replacement text and restyles it.
4. The lead asks for the chart from Google Sheets to be inserted, along with a table and an image. The plugin supports all three kinds of content.
5. Several slides from a different presentation belong in this one, so Claude brings them in.
6. Finally, Claude reorders the slides. Tightening the narrative before a meeting is a third use the listing describes, and moving slides is one way to do it.

The listing's fourth use runs in the other direction. When a colleague shares a deck with the lead, the same plugin lets Claude help review those slides.